Workflow retrieval in Claude Managed Agents (beta) fails in several identifiable cases. No run may have started yet, or a run may still be open. The session may be archived. The agent may no longer have the dynamic workflow in its context, or the phase names it prints may not match that run's `workflow_run.created` event. The person paying may also decline the paid turn. In each case the thing to do is say that the workflow was not read, work from the run's events and threads, and present any conclusion as an inference.